**In my experience, field teams need lots of hand-holding with new tools. How did it go for the IRC's Burkina Faso staff with the Claude dashboards?**

They needed much less than usual, according to Kristy Crabtree of the International Rescue Committee (IRC). She told Anthropic that such tech projects would normally require a lot more coaching. Here the teams took the visualization template that she and the Regional Measurement Advisor had made with Claude and ran with it because it was easy to use. They said things like: "I want to change this, and I actually just did it myself." Crabtree said they came up with better ideas as health professionals working with measurement professionals, and began tracking things like targets versus actuals and associated grants.